**Q: The text after `/remote-control` in Claude Code becomes the session's name, right?**

No. Claude Code 2.1.347 changed the command so that the text is treated as a message: `/remote-control <message>` turns Remote Control on and sends that message to Claude. Naming a session is done with `/rename`. The same release made `/remote-control off` turn Remote Control off.

```
/remote-control <message>
/rename
/remote-control off
```

In order, these turn Remote Control on and send a message, name the session, and turn Remote Control off. If you type an intended session name after `/remote-control`, Claude receives it as a message.